Claude Mythos models get the computer use tool (desktop control through screenshots, mouse and keyboard) on some platforms and not others. Mythos 5.2, Mythos 5.1 and Mythos 5 are all available, outside beta, on the Claude API, Claude Models on Google Cloud (Anthropic managed and Google managed) and Microsoft Foundry (hosted on Anthropic). The Amazon Bedrock availability list has Mythos 5.1 and Mythos 5, while Amazon Bedrock (bedrock-runtime) has Mythos 5.2 and Mythos 5.1. No Mythos model is listed on Claude Platform on AWS or Microsoft Foundry (hosted on Azure).